Hana has poured everything she knows about her team's build pipeline into one Claude Code plugin skill, and the main file is now over 4,000 words. She asks herself how long it is allowed to be and what else needs checking.

The content-quality checks in plugin-dev's skill-development skill give numbers. The SKILL.md body should be focused and lean: 1,500-2,000 words is ideal, and under 5,000 is the maximum. Its best-practices summary separately warns against putting everything in SKILL.md, which it defines as more than 3,000 words without references/. Hana's file is under the cap but falls into that warning.

The remaining content checks are that the body uses imperative/infinitive (verb-first) form, detailed content has been moved to references/, examples are complete and working, and scripts are executable and documented. She moves the detail into references/ and confirms that each script runs and is documented.